**We need session history kept in storage that we run. Self-hosted sandboxes cover that, don't they, since the work happens on our machines?**

They don't. In Claude Managed Agents, the storage for agents, sessions, and session history belongs to the service, and with self-hosted sandboxes Anthropic still runs the service. That option moves only the workspaces where the agent's tools run.

If you must store agents, sessions, and session history yourself, choose self-hosted Claude Managed Agents, where you host the service with its own database as well as the sandboxes. Expect to run and secure that server and database and to install each release. If your requirement turns out to be only that tools execute on your infrastructure, self-hosted sandboxes meet it.